# Cheat sheet: package specs for a Managed Agents cloud sandbox

A Claude Managed Agents cloud environment (beta, header `managed-agents-2026-04-01`) can install software into the sandbox before the agent uses it. The `packages` field inside `config` takes one list per package manager. Six managers are supported, and they run alphabetically, which is the order of this table.

| Key | Ecosystem | Example entry |
| --- | --- | --- |
| `apt` | System packages (apt-get) | `"graphviz"` |
| `cargo` | Rust | `"hyperfine@1.18.0"` |
| `gem` | Ruby | `"rails:7.1.0"` |
| `go` | Go modules | `"golang.org/x/tools/cmd/goimports@latest"` |
| `npm` | Node.js | `"express@4.18.0"` |
| `pip` | Python | `"sqlalchemy==2.0.30"` |

Versions can be pinned, and the examples show different separators: `@` for `cargo`, `go` and `npm`, a colon for `gem`, and `==` for `pip`.

This Python SDK call mixes three managers:

```python
environment = client.beta.environments.create(
    name="rails-schema-diagrams",
    config={
        "type": "cloud",
        "packages": {
            "pip": ["sqlalchemy==2.0.30"],
            "gem": ["rails:7.1.0"],
            "apt": ["graphviz"],
        },
        "networking": {"type": "limited", "allow_package_managers": True},
    },
)

print(f"Environment ID: {environment.id}")
```

Here `apt` runs first, then `gem`, then `pip`.

Three reminders apply:

- Under `limited` networking, an environment with `packages` needs `allow_package_managers` set to `True`. Without it the API answers with a 400 error.
- That flag opens public package registries and code hosts. Any other host the sandbox needs belongs in `allowed_hosts`.
- A unique, descriptive `name` keeps environments distinguishable from one another.